A tool call in a Claude Managed Agents session can stop and wait for a decision from the application. In the Ruby SDK (beta namespace), the tool-use event then has `evaluated_permission` equal to `:ask`, and the stream loop replies with a `user.tool_confirmation` event. In the code, `approve` is a method the developer writes. Such pauses can happen whenever the agent uses `permission_policy: {type: "auto"}`.

```ruby
if event.evaluated_permission == :ask
  client.beta.sessions.events.send_(
    session.id,
    events: [{
      type: "user.tool_confirmation",
      tool_use_id: event.id,
      result: approve(event) ? "allow" : "deny"
    }]
  )
end
```